**How to run recurring work in Claude Code with fewer interruptions**

These steps use features that arrived in Claude Code 2.1.71, 2.1.72 and 2.1.75.

1. **Repeat a prompt on an interval.** The `/loop` command, added in 2.1.71, runs a prompt or a slash command again and again at a set interval:

   ```
   /loop 5m check the deploy
   ```

   That release also added cron scheduling tools for recurring prompts within a session.

2. **Know how to stop scheduled jobs.** Version 2.1.72 added the environment variable `CLAUDE_CODE_DISABLE_CRON`, which immediately halts scheduled cron jobs in the middle of a session.

3. **Start planning in one line.** Since 2.1.72, `/plan` takes an optional description, enters plan mode and begins at once:

   ```
   /plan fix the auth bug
   ```

4. **Check which shell commands are auto-approved.** Claude Code keeps a bash auto-approval allowlist. In 2.1.71 it gained `fmt`, `comm`, `cmp`, `numfmt`, `expr`, `test`, `printf`, `getconf`, `seq`, `tsort` and `pr`. In 2.1.72 it gained `lsof`, `pgrep`, `tput`, `ss`, `fd` and `fdfind`, which cut permission prompts for common read-only operations.

5. **Read hook prompts before confirming.** From 2.1.75, a permission prompt for a hook that requires confirmation names where the hook came from: settings, a plugin or a skill. Completion messages from async hooks became hidden by default in that release, and `--verbose` or transcript mode shows them.

6. **Save a result to disk.** In `/copy`, the `w` key (2.1.72) writes the focused selection straight to a file without the clipboard, which helps over SSH.